**Q: I've changed some code in the knowledge-wiki quickstart (anthropics/claude-quickstarts) and I'm about to commit. Good practice says I should rerun the notebook so the saved outputs match, correct?**

Not in this folder. The `CLAUDE.md` in `managed-agents/knowledge-wiki` says that anyone editing the folder to commit a change should leave the saved outputs of `distill_documents_into_knowledge_wiki.ipynb` alone. Those outputs record a real run, so they shouldn't be regenerated, and they shouldn't be hand-edited to match code changes made later. The rule covers edits made for a commit. A user who is running the notebook for themselves, to build and query the knowledge wiki, runs it as normal.